**"not supported for batch requests": reading the message**

```text
requests[{index}] (custom_id='{custom_id}'): The `fallbacks` parameter is not supported for batch requests.
```

This Claude API error, a 400 `invalid_request_error`, reports that a request in the batch sets `fallbacks`, the field for the server-side fallback beta. The number in `requests[{index}]` and the quoted `custom_id` point to that request. The rejection applies to the whole batch, so take the field out before submitting again.